A podcast-editing startup routes jobs to several Claude models by cost, and its code edits conversation history between turns while sending Claude's reasoning back. The engineer needs a list of which routes are checked for such edits.

The relevant mechanism on Claude Platform is the prefix check, which tests whether `system`, `tools`, or earlier messages changed after a thinking block was produced. It is run by the models with preserved thinking:

- `claude-fable-5-2` and `claude-fable-5-1`
- `claude-mythos-5-2` and `claude-mythos-5-1`
- `claude-opus-5-6` and `claude-opus-5-5`
- `claude-sonnet-5-6` and `claude-sonnet-5-5`
- `claude-haiku-5-5`

Any route that returns thinking blocks to one of these nine IDs should stop rewriting history and add updates as new messages at the end. If the startup calls no model with preserved thinking, it has nothing to change for this check.